**Q: We keep our books in MYOB, so I assume the cash forecast will start from our bank balance there?**

No. According to the cash-flow-snapshot skill in Anthropic's small-business plugin, MYOB is the one ledger that cannot give the opening balance. It supplies only the accounts receivable (AR) and accounts payable (AP) legs. It is read-only, it has no bank or cash balances, and its reporting reaches back three financial years.

The skill has Claude pull AR aging, payables, sales totals and standard payment terms from MYOB, then ask you for the bank balance or take it from a processor. When nobody can supply one, the forecast is headed "no opening balance — net change only", which the skill calls the honest outcome.